**Naming MCP servers one by one instead of flipping a switch**

A developer running a Claude Managed Agents agent under `limited` networking has to let it reach its declared MCP servers, say GitHub and Linear. The quick option is a single setting, `allow_mcp_servers: true`. The other option is to enumerate the domains, with one entry for each server and none omitted. Those entries go in the environment's `allowed_hosts`. With neither in place, creating a session returns a 400.